**Following the life of a Claude Code Security scan project**

Creating a Claude Code Security scan project, archiving or unarchiving it, and migrating it to a new product experience are all logged in the Compliance API under one activity type. That type also captures a user editing the project's settings, lifting a billing pause, or pausing and unpausing scheduled scanning. In the results of `GET /v1/compliance/activities`, these events carry the type `claude_code_security_scan_project_updated`.